The operations director of a mid-sized law firm is writing a briefing note for the partners. A colleague mentioned a product name with a trademark sign that he didn't recognize, and he needs to explain what it refers to.

The name is Legora aOS™. On its Claude Marketplace listing, Legora calls aOS "the agentic operating system for legal work." The listing invites customers to use it "to run entire matters end-to-end across jurisdictions, languages, and every stage of legal work." In his note, the director can therefore describe Legora aOS™ as the system Legora offers for carrying a whole legal matter through all its stages. He attributes the wording to Legora, since providers on the Claude Marketplace are responsible for their own product descriptions.